**Two values of `anthropic-beta` in the Managed Agents API**

The `anthropic-beta` header in the Claude Managed Agents API (beta) has two possible values, and the resource being called decides which one applies. Agents, environments, sessions, vaults, deployments and deployment runs take `managed-agents-2026-04-01`. Memory stores take `agent-memory-2026-07-22` as a replacement for the first value. A memory store request that carries both headers is rejected with a 400.

```
# agents, environments, sessions, vaults, deployments, deployment runs
anthropic-beta: managed-agents-2026-04-01

# memory stores only
anthropic-beta: agent-memory-2026-07-22
```